The set of `error_code` values in the Claude Enterprise Plugins API is open: new codes might be added. The field sits at `error.details.error_code` and is present when one HTTP status has several causes that need different handling. A client that meets a code it does not recognize should handle the response the way it handles that response's status. For example, an unfamiliar code on a `409` gets the client's ordinary `409` handling.